`bytes` values are reviewed in two places when upgrading the `anthropic` Python SDK from 0.x to 1.x. One is the `body=` argument on `client.get`, `client.post`, `client.put`, `client.patch` or `client.delete`, where the value is a `b"..."` literal, an `.encode()` result or a bytes variable. The other is header maps: `default_headers`, `extra_headers` and `ANTHROPIC_CUSTOM_HEADERS`. Those maps also get a check for duplicate casings, meaning one header name written with different capitalization.

```bash
rg -n -F "body=" src/
rg -n -F "default_headers" src/
```